# How to pair a device with Claude's Hardware Buddy bridge

Claude for macOS and Windows can talk to a maker-built device over Bluetooth Low Energy (BLE) using the Hardware Buddy BLE Protocol, documented in the anthropics/claude-desktop-buddy GitHub repository. Pairing takes some preparation on the device and three steps in the app.

**Prepare the device.** Expose the BLE Nordic UART Service, the de-facto standard for serial communication over BLE, with these UUIDs:

| Role | UUID |
| --- | --- |
| Service | `6e400001-b5a3-f393-e0a9-e50e24dcca9e` |
| RX (desktop → device, write) | `6e400002-b5a3-f393-e0a9-e50e24dcca9e` |
| TX (device → desktop, notify) | `6e400003-b5a3-f393-e0a9-e50e24dcca9e` |

Give the device an advertised name that begins with `Claude`, which lets the app's device picker filter to it. If several devices may appear at once, add a few bytes of each one's Bluetooth MAC address to the name so that you can tell them apart in the picker.

**Turn on the bridge.** It is off by default, so enable it in the Claude desktop app:

1. Choose **Help → Troubleshooting → Enable Developer Mode**. A **Developer** menu appears in the menu bar.
2. Choose **Developer → Open Hardware Buddy…** to bring up the pairing window.
3. Click **Connect** and select your device from the scan list. On first use, the operating system asks for Bluetooth permission.

**After pairing.** The window does not have to stay open, because the bridge reconnects to a paired device automatically in the background. Only three things require the Hardware Buddy window: the initial pairing, the stats panel, and the folder drop target.